**Exercise: match the constructor to the language**

Each line below creates a beta SDK client for Claude Models on Google Cloud (Anthropic managed), the Claude API that Anthropic operates behind a Google Cloud project. Name the language and what must be installed.

```text
A  AnthropicGoogleCloud()
B  new AnthropicGoogleCloud()
C  new AnthropicGoogleCloudClient()
D  Anthropic::GoogleCloudClient.new
E  googlecloud.NewClient(ctx, googlecloud.ClientConfig{})
F  AnthropicOkHttpClient.builder().backend(GoogleCloudBackend.fromEnv()).build()
G  anthropic::platforms::google_cloud::Client::from_env()?
H  new Client()
```

**Answers**

- **A is Python.** Run `pip install -U "anthropic[google_cloud]"`, then write `from anthropic import AnthropicGoogleCloud`.
- **B is TypeScript.** Run `npm install @anthropic-ai/google-cloud-sdk`, then write `import { AnthropicGoogleCloud } from "@anthropic-ai/google-cloud-sdk"`.
- **C is C#.** It needs `dotnet add package Anthropic.GoogleCloud` and `using Anthropic.GoogleCloud;`.
- **D is Ruby**, set up with `gem install anthropic googleauth`.
- **E is Go**, and it returns `*googlecloud.Client` plus an error. Run `go get github.com/anthropics/anthropic-sdk-go/v2` and import `github.com/anthropics/anthropic-sdk-go/v2/googlecloud`. Projects still on the bare path use `github.com/anthropics/anthropic-sdk-go` at v1.83.0 or later with `github.com/anthropics/anthropic-sdk-go/googlecloud`. Combining the two paths does not compile.
- **F is Java.** `GoogleCloudBackend` lives in `com.anthropic.googlecloud.backends`. The build needs `com.anthropic:anthropic-java-google-cloud` alongside `com.anthropic:anthropic-java`, both at the same latest version.
- **G is Rust**, after `cargo add anthropic --features google-cloud`.
- **H is PHP.** The short name comes from `use Anthropic\GoogleCloud\Client;`, and the install is `composer require anthropic-ai/sdk google/auth`.

**Follow-up: would `AnthropicVertex` belong in this list?** It would not. A client name containing `Vertex` belongs to Google Vertex AI, the separate Google-operated offering.